**`Claude Code is being updated by npm on this machine`**

This message appears on npm installations of Claude Code when a reinstall outlasts the automatic wait for starting the background service, the process that hosts background sessions:

```text
Claude Code is being updated by npm on this machine (still not runnable after 2 min, EACCES) — try again when the update finishes
```

Before showing it, Claude Code waits and retries on its own: up to ten seconds, and up to two minutes while an npm install of Claude Code is visibly still running on the machine. The longer wait applies from v2.1.257.